Structured outputs, where Claude's response conforms to a JSON schema included in the request, are supported by six Claude 4-generation models on Claude Platform. Four are Opus models: `claude-opus-4-8`, `claude-opus-4-7`, `claude-opus-4-6` and `claude-opus-4-5-20251101`. The remaining two are the Sonnet model `claude-sonnet-4-6` and the Haiku model `claude-haiku-4-5-20251001`.